**Block order for tool results + user interjection + harness reminder, Claude Sonnet 5.5?**

Use two messages, in this order:

1. A user message that holds the `tool_result` blocks first, then the user's words as a text block after the last `tool_result`.
2. A separate mid-conversation system message that holds the notice from your harness (the code that runs the agent loop), such as a reminder.

A harness notice and the user's words must never share a block, and user text must never go inside a `tool_result` block. Claude Sonnet 5.5 is trained to resist malicious instructions that arrive through tool results, and it sometimes treats a real user message as a possible injection. Delivering the words as a user turn in this layout is the way to avoid that misread.